A freelance web developer, Jonas, lets a Python agent run setup scripts in a client project. One script overwrote his hand-tuned `.env` file, so he now copies it elsewhere before every run and restores it afterward.

The Python Agent SDK's sandbox settings can block that write. To keep sandboxed commands from writing to a file, Jonas lists the file under `denyWrite` inside the `filesystem` key. The entry is the file's absolute path:

```python
from claude_agent_sdk import ClaudeAgentOptions

options = ClaudeAgentOptions(
    sandbox={
        "enabled": True,
        "failIfUnavailable": True,
        "filesystem": {"denyWrite": ["/home/user/project/.env"]},
    }
)
```

The rule covers sandboxed commands, which is why `enabled` is `True`. Jonas also sets `failIfUnavailable`, because the Python SDK otherwise runs commands unsandboxed, with a warning on stderr, when the sandbox fails its startup check.